**`sub`, `aud` and `kubernetes.io` in an EKS projected JWT**

`sub` names the Kubernetes service account in the JSON Web Token (JWT) that an EKS pod presents for Claude API Workload Identity Federation. Its format is `system:serviceaccount:<namespace>:<service-account-name>`. `aud` is an array, and `kubernetes.io` is an object that holds the namespace and the account's `name` and `uid`:

```json
{
  "iss": "https://oidc.eks.us-west-2.amazonaws.com/id/6FA42E7BFDE8549CB...",
  "sub": "system:serviceaccount:inference:inference-worker",
  "aud": ["https://api.anthropic.com"],
  "kubernetes.io": {
    "namespace": "inference",
    "serviceaccount": { "name": "inference-worker", "uid": "..." }
  },
  "exp": 1775524120,
  "iat": 1775523520,
  "jti": "..."
}
```